**Client registration order in MCP authorization**

Client registration gives a Model Context Protocol (MCP) client a client ID that the authorization server accepts. A client that supports both approaches should try them in this order:

1. Pre-registration, for a client that already has credentials for this authorization server.
2. Client ID Metadata Documents, for a client and server with no prior relationship, which is the most common case.

If neither is available, the client should ask the user to enter the client ID of a client registered with the authorization server, along with the client secret if there is one.